**First draft of my campaign brief from Claude Cowork was fine but not great. Any quick fixes?**

Try either of two. One is to give Claude an example to match: drop one you like into the working folder, the folder Claude reads from through the Claude desktop app, and Claude matches its structure and voice. The other is to ask for options by adding this to your prompt:

```
draft three versions with different angles
```

From the three versions, pick the one that works best, or mix the best lines from each into a final draft.